Tracing property lines in a desktop mapping program takes precise pointer placement, so a land surveyor's developer wants Claude to see the display, enlarge a region, and learn where the pointer sits. His first draft returns a sentence such as "pointer is near the top left".

In the beta computer toolset of the Claude TypeScript SDK (also available in the Python SDK), these three tools have typed return values. `screenshot` and `zoom` each return a `BetaScreenshotResult`, which Claude receives as one image block. `cursor_position` returns a `BetaComputerCursorPositionResult`, which Claude receives in the form `X={x},Y={y}`.

In his driver, the subclass of `BetaAbstractComputerToolset20260801` that operates the desktop:

```typescript
protected override async cursor_position(
  ctx: BetaToolsetCallContext,
  input: BetaComputerCursorPositionInput
): Promise<BetaComputerCursorPositionResult> {
  const { x, y } = await this.display.cursor();
  return { x, y };
}
```

If his screenshots differ in size from the display, he converts `x` and `y` to screenshot pixels before returning them.